The hookify plugin's configure command is defined in `plugins/hookify/commands/configure.md` in Anthropic's GitHub repository anthropics/claude-plugins-official. Its frontmatter describes it this way:

```
description: Enable or disable hookify rules interactively
```

Hookify rules are markdown configuration files that define patterns to watch for and messages to show when those patterns match. The configure command works on rules that already exist and toggles them on or off through an interactive interface.